**Troubleshooting: a renamed Claude Desktop on 3P key does not behave as configured**

Six managed-configuration keys in Claude Desktop on 3P have both a newer name, used from version 19.28495.0, and an earlier name that starts with `cowork`. Three problems trace back to this pairing.

**Symptom: after a change to `workspaceVmDiskSizeGB` or `allowedEgressHosts`, some devices lose the setting, and other settings switch off.**
Those devices probably run a version older than 19.28495.0. Such a version leaves a setting with a newer name unset and can turn off additional settings as well. Go back to the earlier name, such as `coworkVmDiskSizeGB`, update every device to 19.28495.0 or later, and only then adopt the newer name.

**Symptom: an edit to an exported configuration file has no effect.**
Check whether the file holds the setting twice. Exports from the in-app configuration window on macOS or Windows can include both names. Suppose you changed `coworkSessionRetentionDays` but left `taskSessionRetentionDays` as it was. With both present in one place, Claude Desktop follows the newer name's value and uses the earlier one only if the newer value is blank. Set the two entries to the same value.

**Symptom: a value set under a newer name on a Claude apps gateway was never checked.**
A gateway that serves Claude Desktop settings forwards a newer key name without checking what it holds. On the gateway, write the earlier names, for example `coworkEgressAllowedHosts` instead of `allowedEgressHosts`.